**Q: Lowering `review_expiry_days` only affects new objects, correct? Our Enterprise Frontier Safeguards S3 bucket has been in use for a while and I want a shorter window going forward.**

That's not how it works: the change reaches existing files as well. In a customer-owned Amazon S3 bucket for Enterprise Frontier Safeguards (EFS, in beta), `review_expiry_days` in Terraform, or `ReviewExpiryDays` in CloudFormation, is the number of days after which Safety Case files and your team's responses expire. A new number applies to the files already in the bucket too. Lowering it can expire older files and remove earlier versions. Files also expire with their reviews unfinished, so talk to your Anthropic account team before setting a low number.